Priya leads a small app team and has believed for months that price is why people cancel. She now has twelve interview transcripts and privately hopes they will prove her right before the planning meeting.

If she runs `/synthesize-research` from Anthropic's product-management plugin (GitHub repository anthropics/knowledge-work-plugins), the skill works against that hope. One of its tips to Claude reads: "Let the data speak. Do not force findings into a predetermined narrative." Claude may ask whether she is investigating a specific question or hypothesis, but the findings are built from the transcripts: it extracts observations, groups them into themes, counts how often each appears across participants, and notes contradictions and surprises. Price becomes a finding only if the interviews support it. Should most participants talk about something else, the synthesis reports that theme, because a story fixed in advance is what the skill tells Claude to avoid.